**Hours in, it asks permission for a step we already agreed on**

*Long Claude Fable 5 session, then "Shall I apply the change?" It has everything it needs. Do I re-explain the task?*

There's no need. Deep into a long session, Claude Fable 5 occasionally stops early in one of two ways: it pauses for permission although it has enough to proceed, or it ends the turn with a text-only statement such as "I'll now run X" and never issues the tool call. Replying "continue" or "go ahead and do it end to end" is sufficient.

To define when a pause is appropriate, add a checkpoint instruction to the prompt: stop for the user only for a destructive or irreversible action, a real change of scope, or input that only the user can provide.